# Decision guide: choosing a URL option for a Claude connector listing

When you submit a remote MCP server as a Claude connector, the submission portal's **Connection** step asks how users reach it. Match the option to your deployment.

- **One address for everyone:** choose **Universal URL**. Every user connects to the same URL.
- **A fixed set of addresses, such as one per region:** choose **Multiple URLs**. You list labeled URLs, and users pick one when they connect.
- **A different address for each customer:** choose **URL pattern**. Users enter their own URL, which must match a regular expression that you supply.

**Check the publishing cost.** A new submission can use any option under **Users connect to different URLs**, such as **Multiple URLs** or a **URL pattern**. That listing can be published only once it has the **Verified** label, and its review takes longer.

**Check your authentication type.** You pick it separately, but the URL option restricts which types work:

| Type | Universal URL | Multiple URLs | URL pattern |
| - | - | - | - |
| `oauth_dcr` | Yes | Yes | Yes |
| `oauth_cimd` | Yes | Yes | Yes |
| `oauth_anthropic_creds` | Yes | Yes | No |
| `custom_connection` | Yes | No | Yes |
| `none` | Yes | Yes | Yes |

Here `oauth_dcr` is OAuth with Dynamic Client Registration, `oauth_cimd` is OAuth with a Client ID Metadata Document, `custom_connection` is a custom URL or OAuth client credentials entered at connection time, and `none` is an authless server.

The `oauth_anthropic_creds` type means that Anthropic holds a client ID and secret that you create. It is available to listings labeled **Community** and to listings labeled **Verified**. Its one gap in the table exists because the credentials are tied to exact server URLs, while a URL pattern has each customer enter their own.